Before letting his two salespeople record meetings by typing three words, Devraj, who owns a commercial cleaning company, wants to know what happens between the request and the finished record.

The log-call worked example for the crm-autopilot skill, part of Anthropic's small-business plugin, takes the request "Log this call." through six steps:

1. **Identify intent.** The request is recognized as the call path.
2. **Gather context.** The calendar event is found and confirmed, and its details are read.
3. **Resolve contact and deal.** Attendees are looked up in HubSpot and the deal is matched.
4. **Execute.** The call activity is written on the deal.
5. **Approval gate.** The contact creation was announced before writing, and the activity is written inline because the user explicitly asked for it.
6. **Report.** The user is told what was logged and created.

Devraj can see from this order that the lookup and matching come before the activity is written.